The no-extra-cost result in a Claude API latency report is the best configuration found at no more than today's cost. Whenever a lever that costs money was measured, this result appears side by side with the best configuration within the user's cost limit. It shows what the changes deliver with no money added, and the gap between the two results is what the extra dollars buy. Each side lists seconds, quality, cost per task and the number of runs behind it. Reporting only the faster, more expensive configuration hides what the other changes contributed.